The `<Version>` element of an Office add-in manifest determines whether M365 Admin Center accepts a re-upload. Admin Center silently ignores an upload that carries the same `<Version>` as before, so a fix uploaded without bumping the fourth segment of the version never takes effect. The claude-for-msft-365-install plugin's `debug` command, written for Claude for Office deployments, says to confirm what is being served by opening M365 Admin Center → Integrated apps → the add-in and checking the listed version.